To check whether a Team or Enterprise organization has received Claude's redesigned admin navigation, open Organization settings and look at where searching happens. A box placed within the menu belongs to the earlier layout. Finding it moved up to the top of the page, outside the menu, confirms that the organization now has the new Organization settings menu.